**Can `ant` read both my key and my request body from standard input?**

*I was planning to pipe the key first and the JSON body right after it.*

No. In the `ant` CLI, `--api-key-stdin` and `--auth-token-stdin` consume all of standard input, leaving nothing for a body. A command that uses either flag has to take its request body from flags.

The stdin flags suit the case where a secret manager prints the credential and you pipe it in:

```bash
op read op://vault/anthropic/api-key | ant --api-key-stdin models list
```

They are among the replacements for `--api-key` and `--auth-token`, which v2.0.0 (the release for Claude API version `2026-10-21`) removed. The environment variables `ANTHROPIC_API_KEY` and `ANTHROPIC_AUTH_TOKEN` are the other way to supply a credential without using standard input.